A developer who has used Claude Opus 5 on claude.ai might be curious about which system prompt the model runs with there. That prompt is public, and it is described as the one Claude Opus 5 uses on both claude.ai and the Claude apps. To read it, the developer opens the system prompts overview in the Claude Platform release notes and goes to the Claude Opus 5 system prompt: https://platform.claude.com/docs/en/release-notes/system-prompts/overview#claude-opus-5.